The `Active matter:` line in Anthropic's claude-for-legal product-legal plugin is the single source of truth for which matter is active. It appears under `## Matter workspaces` in the practice-level CLAUDE.md, and no separate state file exists. The `switch` subcommand of the `matter-workspace` skill edits this line, and the `none` subcommand sets it to the following value:

```
Active matter: none — practice-level context only
```